Hana, an administrator at an insurance broker, intends to bring the claims department onto Claude Cowork by switching on access for everyone and forwarding the pilot's welcome email. She suspects that people will ask a few questions and drift away.

Anthropic's advice for each new team in an enterprise Claude Cowork rollout is more deliberate:

1. Identify 2–3 high-value delegation workflows, meaning real tasks that the team can hand to Claude and get back as finished work.
2. Appoint a local champion, an enthusiastic adopter who supports colleagues.
3. Deliver tailored onboarding through department-level enablement sessions, each centered on a real task from the team's actual work.

On the admin side, expanding means adding RBAC (role-based access control) groups progressively and enabling additional connectors, the links to apps and services, according to each team's needs.